**Q: We plan to object to this subpoena. Why would the claude-for-legal skill still build a plan for handing over documents, and what goes into it?**

The subpoena-triage skill in Anthropic's litigation-legal plugin reasons that a company often produces some of what is requested even while objecting. Its compliance plan therefore covers six items:

- The likely scope of production after objections
- Custodians to search, by name and system
- The date range
- The review protocol: whether the company itself, outside counsel or contract reviewers review for privilege
- The production format, per the subpoena or a negotiated protocol (TIFF plus load file, native, or PDF)
- Privilege log requirements, including format and fields